Connector file transfers are a Claude feature that handles two kinds of request. In the first, the user asks Claude to send a file to a connected app, which is an app linked to Claude through a connector. In the second, the user asks Claude to save a file that the app offers. Claude's changelog illustrates the feature with a deck that Claude made being put into the user's cloud storage.